**Can I audit a Bundle's GitHub access just by reading its repository lists?**

*I'm building an inventory of what Claude can touch on GitHub. If I dump both lists for each Claude Tag Bundle, is that the complete picture?*

No. A Claude Tag Bundle, which gives Claude GitHub access wherever it is attached in Slack, has two lists: `repositories` for write access and `read_only_repositories` for read-only access. A Bundle can also hold access that neither list shows, so the lists are not a full audit. The Claude Tag API (beta, Claude Enterprise organizations only) returns both in one request, shown here in Python:

```python
client = anthropic.Anthropic()

result = client.beta.organization.claude_tag.bundles.repositories.retrieve(
    "capp_011CZkZjLP1cWxj5EtMmdgbq"
)

print(result.repositories)
print(result.read_only_repositories)
```

Label that output in your inventory as listed access, and account separately for access that the lists leave out.